Marta runs a small translation business and once told Claude Cowork, through a standing setting, to always use British spelling and keep summaries short. Her Pro account has just moved to the new Claude experience, in which Cowork and chat share one entry point, and she can no longer find the place where she typed those rules.

The setting she used, Cowork's Global instructions, has been folded into Instructions for Claude. She finds it at Settings > Your Claude, or at Settings > Account if she still has the older Settings layout. Instructions for Claude are preferences that apply to every conversation, so Marta should read through what is there and confirm it says what she wants. The merged experience is available on Pro, Max, and Ultra plans, and on Team and Enterprise plans where Chat and Cowork unified is turned on.